The Zapier connector listing for Claude offers four example requests under the heading "Try asking." They are "When a new lead comes in, add it to my CRM and text me," "Sync two apps so new Shopify orders land in Google Sheets," "Which QuickBooks invoices are unpaid?" and "Post this update to our LinkedIn company page."